**Q: What access level does Binder Gauntlet work need, and does following the guide guarantee that we're in scope?**

Anthropic's Binder Gauntlet guide expects its binder design use case to fall under the access program's Standard Use grant. In support, it notes that the program's launch post names basic science and R&D among the areas Standard Use is designed for, and that "Drug and countermeasure discovery and preclinical support" is a published category. That expectation is not a guarantee. The guide cautions that whether your own work is in scope is decided by the use case your organisation declared and had approved, not by the guide. If you are unsure which category to file under, it says to ask your program contact.